A user who says "just give me the TLDR" wants the outcome first, and Claude Fable 5 can be prompted to put it there, ahead of detail and reasoning. Shortness should come from leaving out whatever wouldn't alter the reader's next step, and never from jargon, fragments, abbreviations or arrow chains like A → B → fails. The brevity prompt that sets this up states the priority directly:

```text
Being readable and being concise are different things, and readability matters more.
```